**What is AfterShip Channels for TikTok Shop? I came across the name while browsing Claude add-ons.**

AfterShip Channels for TikTok Shop is a plugin listed in the Claude marketplace, where it appears under the tagline "List, sync & grow your TikTok Shop business". Its listing says that the plugin brings multi-channel commerce and affiliate operations into Claude. The commerce side concerns selling across several channels, with TikTok Shop among them, and the affiliate side concerns promoting products through creators and influencers. The listing describes both as becoming a native part of a seller's AI workflow.